# Three Stages Compared: Where the Early Reachability Audit Fits

The attack-surface-analysis skill in the Claude Security plugin for Claude Code runs as a pipeline, and its stages differ in how they treat configuration.

| Stage | Configuration view | What it covers |
|---|---|---|
| 1 | Default only | What the default configuration reaches; it gates what default functionality does not use |
| 2, the Early Reachability Audit | Independent of configuration | Identification of paths reachable before authentication, without victim interaction, or before the protocol state transition that should gate them |
| 3 | Non-default combinations | How those combinations interact, silently disabling enforcement or leaving accepted-but-inconsistent state |

**How stage 2 feeds the others.** The stages compose in two directions. An unintended-early path is one that runs before a boundary although its function does not require it. When such a path is reachable in the default configuration and default functionality does not use it, stage 2 marks it as a candidate for gating in a future stage-1 run. Looking forward, the authentication boundary and the state guards that stage 2 records are placed in the handoff, where stage 3 receives them as enforcement points.

**What only stage 2 covers.** Some early code is used, is intended, and cannot be gated. Credential parsing is an example, because identity cannot be checked without it. Of the three stages, the Early Reachability Audit alone addresses this code, which can only be audited in proportion to its exposure.

**What stage 2 does not claim.** Its comparison concerns reachability ordering: the moment input is processed set against the moment it is permitted. It is not a test of protocol conformance, and it makes no broader compliance claims about the program.